**Three setups came out at 2.1, 2.2 and 2.3 seconds in my Claude API latency comparison. Lowest number wins?**

Only if your test for a difference in seconds, chosen before the search began, can actually separate them. In a measured latency search on an eval, configurations that this test can't tell apart are tied, whatever their raw figures say.

Break the tie in this order:

1. Higher quality.
2. Lower cost.
3. Fewer changes from the baseline, which is your current setup.

So if all three are tied and the 2.3-second configuration has the highest quality, it's the one you choose. Cost only matters when quality doesn't settle it, and the number of changes comes last.